**`managedMcpServers` in managed settings**

`managedMcpServers` is a key in managed settings on a Claude Code self-hosted runner host. It provides HTTP and SSE MCP servers without taking exclusive control, so servers from the other sources still load. The key requires Claude Code v2.1.259 or later. It is the way to supply servers through managed settings, because `settings.json` doesn't carry MCP server definitions and the settings schema has no top-level `mcpServers` field. Self-hosted environments are in public beta on Team and Enterprise plans.